**Q: My type definitions force `type: "object"` on an MCP tool's `outputSchema`. What did SEP-2106 change that type to?**

Your definitions match the older TypeScript shape, which required an object type and allowed only `properties` and `required`:

```typescript
outputSchema?: {
  type: "object";
  properties?: { [key: string]: object };
  required?: string[];
};
```

SEP-2106, the Model Context Protocol (MCP) proposal created on 2026-01-06 and now Final, replaces it with:

```typescript
outputSchema?: {
  $schema?: string;
  [key: string]: unknown;
};
```

The field, which describes a tool's output, is still optional. The fixed `type` member is gone, an optional `$schema` string is added, and any other key is accepted, so the schema can validate arrays, primitives or compositions. Since the SEP omits changes made after finalization, verify against the current MCP specification.